The legal-response skill in Anthropic's Legal Productivity Plugin handles requests for non-disclosure agreements (NDAs) in four sub-categories: sending the organization's standard form NDA, accepting a counterparty's NDA with markup, declining an NDA request with an explanation, and NDA renewal or extension. For these responses the skill lists four key template elements, namely the purpose of the NDA, a summary of standard terms, execution instructions and timeline expectations.